Some configuration warnings in Claude Code show up below the prompt only in a short form, such as `this model isn't recognized`. Their complete wording is available through the `/notifications` command in sessions that include it. A warning from a previous session might not be listed there; in that case the place to check is **System diagnostics**, a section of the `/status` output.